One string serves for both downloading and importing the Go library for the Claude API. After a developer makes a folder with `mkdir claude-quickstart && cd claude-quickstart` and turns it into a module with `go mod init claude-quickstart`, that string goes on the command line after `go get`. It is then repeated, in quotes, among the imports of `main.go`. The string is the Anthropic Go SDK's module path, `github.com/anthropics/anthropic-sdk-go/v2`.

```bash
go get github.com/anthropics/anthropic-sdk-go/v2
```

```go
import "github.com/anthropics/anthropic-sdk-go/v2"
```